A cost dashboard that splits Claude API output into reasoning and everything else needs two numbers from the response: the billed total and the portion of it spent thinking.

```json
"usage": {
  "input_tokens": 64,
  "output_tokens": 505,
  "output_tokens_details": {
    "thinking_tokens": 163
  }
}
```

Here the charge is for 505 output tokens, not 668, because the 163 reasoning tokens are already inside the total. The total comes from `usage.output_tokens`, and the field that gives the reasoning portion is `usage.output_tokens_details.thinking_tokens`.